**How to start measuring Claude Code use on the Claude Platform**

These steps are for an organization that uses the Claude Platform and wants to know how much its developers work with Claude Code.

1. **Pick the API.** The Claude Code Analytics API tracks Claude Code sessions, code changes and tool usage. It is part of the Admin API and reports daily metrics for each user: sessions, lines of code, commits, pull requests, tool acceptance and estimated cost by model.
2. **Find an organization admin.** This is the role that can create the credential you need.
3. **Create a Console Admin API key.** The admin makes it on the Admin keys page in the Claude Console. Keys of this type start with `sk-ant-admin01-`, and this is the key type that the Claude Code Analytics API uses.
4. **Decide whether you also need token figures.** Questions such as "how many tokens did our organization consume?" and "what did they cost?" belong to the Usage and Cost Analytics API. It is a different API from the Claude Code Analytics API, and it serves both Claude Console and Claude Enterprise organizations.
5. **Know where the key stops.** A Console Admin API key cannot call the Claude Enterprise Analytics API, which reports on Claude Enterprise organizations. That API appears under the same Admin API reference as the Claude Code Analytics API, but the two are separate. An organization that uses both the Claude Platform and Claude Enterprise can provision both key types and use each API for its own data.